**Q: If the MCP tunnel is already encrypted, can I drop OAuth on my MCP servers?**

Keep it. Requests through MCP tunnels on Claude Platform (research preview on the Claude API) are protected by three independent layers, and each one addresses a different threat:

- Outer mTLS (mutual TLS) between Anthropic and the transport provider, combined with IP validation, keeps unauthorized clients from reaching the tunnel.
- Inner TLS, running from Anthropic's back end to your proxy, prevents the transport provider or any network intermediary from inspecting payloads.
- OAuth on every Model Context Protocol (MCP) server prevents authenticated tunnel traffic from using MCP tools without authorization.

That last threat is the one OAuth covers, and configuring OAuth on each server is your organization's responsibility.